**Contribution rule for the Claude Code Base Action mirror**

The mirror repository of the Claude Code Base Action (`base-action`) carries a bold instruction: "Do not submit PRs or issues to this repository." Contributors are sent to the main repository, anthropics/claude-code-action, from which the mirror is automatically produced. The disclaimer gives three destinations there:

- Report issues: https://github.com/anthropics/claude-code-action/issues
- Submit pull requests: https://github.com/anthropics/claude-code-action/pulls
- View documentation: https://github.com/anthropics/claude-code-action#readme